**`content` and `content_size_bytes`**

In the items returned by the Anthropic Terraform provider's `anthropic_beta_bedrock_memories` data source, `content` is a memory's UTF-8 text, with a maximum size of 100 kB (102,400 bytes). It is `null` when the `view` argument is `basic`. The companion field `content_size_bytes` reports the size of that content in UTF-8 bytes and is set regardless of `view`.